**Q: Most expensive Claude model per token? Guessing it's one of the Fable or Mythos ones.**

The top rates in Anthropic's pricing table belong to two older models, Claude Opus 4.1 and Claude Opus 4. In USD per MTok (million tokens), each is listed at $15 for base input, $75 for output, $18.75 for 5-minute prompt cache writes, $30 for 1-hour prompt cache writes and $1.50 for cache hits and refreshes. The Claude Fable and Claude Mythos models top out at $10 input and $50 output.

Both Opus models are retired, with exceptions. Claude Opus 4.1 remains on Claude Models on Google Cloud (Google managed) and on Bedrock. Claude Opus 4 remains only on Claude Models on Google Cloud (Google managed).